Forty restaurant groups use an inventory-ordering assistant, and its lone backend developer is estimating how much work it takes to let some of them ask Anthropic not to retain their data. He fears repeating the whole setup for every group.

On Claude Platform, the flow in which end customers apply to Anthropic for zero data retention (ZDR) has six steps, and only four of them repeat. Step 1, separating traffic into two workspaces, and step 2, accepting the Platform Zero Data Retention terms, are done once. Steps 3 through 6 are done per end customer: create a user profile, send an enrollment link, check for approval, and move the traffic. His estimate should list the first two as one-time setup and multiply the other four by the number of restaurant groups he refers.